**How to write buttons for a Zoom Team Chat chatbot card**

Buttons in a Zoom Team Chat chatbot card are defined in an `actions` component, and clicking one triggers a webhook. The steps below follow the message card reference in the team-chat skill of the Zoom plugin, a partner-built plugin in the `anthropics/knowledge-work-plugins` repository.

1. **Count the buttons.** The reference allows no more than 5 buttons per message.
2. **Name the action.** It recommends labels that are clear and action-oriented. Its good examples are "Approve Request", "View Details" and "Cancel Order". It advises against vague wording and cites "OK", "Click Here" and "Button" as labels to avoid.
3. **Check the length.** Each button's text can run to 40 characters at most. All three recommended labels fit with plenty to spare: the longest, "Approve Request", is 15 characters.
4. **Preview the result.** The testing tool that the reference names is the Team Chat App Card Builder (https://appssdk.zoom.us/cardbuilder/), which lets you preview the design, test the layout and generate the JSON.

This component uses two of the recommended labels and two of the five available buttons:

```javascript
{
  "type": "actions",
  "items": [
    { "text": "Approve Request", "value": "approve", "style": "Primary" },
    { "text": "View Details", "value": "details_500", "style": "Default" }
  ]
}
```

In each item, `text` holds the label that the 40-character limit governs. The `style` property takes `Primary` for a blue button, `Danger` for a red one or `Default` for a gray one.